**Decision guide: matching a Zoom Phone request to a scenario**

The partner-built Zoom plugin for Claude, found in Anthropic's knowledge-work-plugins repository on GitHub, has a Zoom Phone skill whose high-level scenarios file names eight integration patterns. They are the Smart Embed CRM softphone, click-to-call from a lead table, SMS follow-up automation, the call disposition and notes pipeline, the real-time supervisor dashboard, call history modernization, call handling admin automation, and the blended Phone + Contact Center journey. The questions below separate three patterns that address quite different problems.

**Do users need to start calls from a list of contacts?** Choose click-to-call from a lead table. A contact row can launch the call through `zp-make-call` or through a URI scheme, which is a link with a special prefix. The pattern also has the application subscribe to call status events so that the UI updates.

**Does existing code still read legacy call log fields?** Choose call history modernization. The work is a migration to call history/call element IDs, with the condition that backward compatibility is maintained for old records.

**Do some phone conversations need to continue in Zoom Contact Center?** Choose the blended journey. Phone interactions are routed into Contact Center follow-up or escalation workflows, and shared context from the customer relationship management (CRM) system links the two.

A request that answers no to all three questions may fit one of the other five patterns, which cover the sidebar softphone, SMS, dispositions and notes, supervisor monitoring, and routing administration.